**`email_domain_not_allowed` (Claude API Invites error)**

`email_domain_not_allowed` is an error code of the Claude API's organization Invites resource, sent with HTTP status 400. It applies when the organization restricts invites to an allowed list of email domains. Two situations trigger it: the list is empty, or the list does not include the domain of the email address.

```
error_code: "email_domain_not_allowed"
```